**Apache 2.0 and MIT licenses in Anthropic's @claude plugins**

React, ReactDOM, react-is and Recharts are third-party JavaScript libraries that keep their original MIT licenses when bundled in claude-tag-data-viz, the charting plugin for @claude (Claude Tag). Apache License 2.0 is the license of the repository that contains the plugin. Anthropic actively maintains that repository and welcomes bug reports and PRs for it. It is published on GitHub as anthropics/claude-tag-plugins.